Some mistakes an agent must never make, or they must be caught every time they occur. Anthropic's forward deployed engineers have the working team agree a short list of these with risk and compliance stakeholders, and they note that tiering the kinds of risk makes per-tier accuracy targets possible. Within the acceptance criteria of their agent playbook, designed in Step 05, this list is labeled "critical errors."